Two systems that logged the same plant event should agree on its time once their declared time settings are applied. Claude for Manufacturing uses that fact to test the answers given in its time interview: Claude converts the event's timestamp from each system with the freshly captured declarations and reports any gap. If the gap is anything other than zero, the declared time configuration is wrong. The `onboarding` skill names this test the offset self-check and runs it in Step 4 as its check for clock skew.